In the logs of a language tutoring app, one retry keeps failing. The app runs on Claude Managed Agents (beta, header `managed-agents-2026-04-01`), and code in its cloud sandbox, which has `limited` networking, sends a Messages API request that tries to redeem a fallback credit. The response has status 400, and its message includes this text:

```
cannot be redeemed from a sandbox with restricted network access; retry without it
```

The Claude API returns this error to Messages API requests that redeem a fallback credit from a `limited` sandbox. The developer has two ways forward. One is to move the call out of the sandbox, so the request no longer originates from restricted networking. The other is to catch this 400 error and send the request again without the credit.